# How to update an old setup of the Slack × Claude Managed Agents app

These steps are for anyone who set up the Slack × Claude Managed Agents app from the anthropics/claude-cookbooks repository and now wants to run the version in `anthropics/claude-quickstarts`. Claude Managed Agents is Anthropic's hosted runtime for stateful, tool-using agents, in which an agent and a sandboxed environment are defined once and then run in sessions. According to the claude-cookbooks README for the example, the app's behavior is unchanged by the move, and three parts of the setup are different.

## 1. Use the new way of creating the agent and environment

The definitions now sit in YAML files that match `agents/slack-assistant/*.yaml`. The agent and environment are created with the `ant` CLI, a command-line tool, and this script:

```bash
./agents/setup.sh
```

Do not reach for `bun run setup`. That command belonged to the old version and is gone.

## 2. Change the webhook endpoint URL

The Anthropic webhook route in the old version was `/cma-webhook`. The claude-quickstarts version uses `/managed-agents/webhook`. Open Claude Console, go to Manage → Webhooks, and update the endpoint URL so that it points to the new route.

## 3. Put configuration in the file that the app reads

The old version took its settings from `.env.local`. The claude-quickstarts version reads `.env` instead, so the app's configuration belongs in that file.